`axt-verify run` does not resume exactly where the last run stopped. When it reads Access Transparency events from the Compliance API Activity Feed to check them against the transparency log (beta), it backs up 7 days, measured by `created_at`, from the newest event the previous run read. Events listed late or out of order are collected that way. The feed's delivery time is 2 business days, which is shorter than the overlap. To use a different duration, set `--overlap`.